Plugins API integrations are affected by a change announced on January 7, 2027, which reaches organizations gradually. When a member-owned plugin gets a Git-synced update, that update can now wait for its content scan, and the member keeps the version they already have in the meantime. Two kinds of Plugins API code need updating as a result: code that assumes the newest version is the served version, and code that looks in the plugin's scan result for failed updates.